Messages exchanged on behalf of an MCP task need a way to show which task they came from, from the start of the request to its end. SEP-1686, the Model Context Protocol Tasks proposal (created 2025-10-20, describing the experimental feature shipped in the `2025-11-25` specification), makes this tagging mandatory for all three message kinds: requests, responses and notifications. The tag goes in `_meta` and names the task by ID, under the key `modelcontextprotocol.io/related-task`:

```json
{"modelcontextprotocol.io/related-task": {"taskId": "786512e2-9e0d-44bd-8f29-789f320fe840"}}
```